The memory tool's `view` command on a directory expects the application to return a listing in a `tool_result` block. In an example for the Claude API (Claude 4 and later models), the content opens with a header sentence and continues with one line per entry: a size, a tab, then the path.

```json
{
  "type": "tool_result",
  "tool_use_id": "toolu_01C4D5E6F7G8H9I0J1K2L3M4",
  "content": "Here're the files and directories up to 2 levels deep in /memories, excluding hidden items and node_modules:\n4.0K\t/memories\n1.5K\t/memories/customer_service_guidelines.xml\n2.0K\t/memories/refund_policies.xml"
}
```